# Five mistaken beliefs about Claude API latency work

**"Streaming and caching make the model less capable."** Prompt caching, streaming and thinking display are request and display settings. They aim to cut the wait, or the portion of it that a person sees, while leaving what the model can do unchanged. They still go through an eval, as every latency change does.

**"A lever known to help will save a predictable number of seconds."** General expectations describe direction only. Size depends on which model runs, what the workload is, how heavy traffic is, the time of day and the network.

**"Cleaning up an old prompt always makes it shorter."** Reviewing instructions, skills and tool descriptions written for older models is one route to a leaner prompt. Such an audit may also find a tool that is under-described and lengthen its description. Its output is a change like any other and needs timing.

**"Clearing old conversation content is free."** Context editing removes older content from a long conversation on the server, and each clear restarts the prompt cache at that point. A clear should be large enough to justify the restart. Recall, meaning whether the model still handles details from earlier in the conversation, needs checking on the eval.

**"Fewer input tokens always means a faster task."** Trimming, deferring material with tool search or skills, and narrowing data access can each add a call or move tokens elsewhere. The model may also spend turns fetching content that was once inline. The eval decides which reductions stay.